When Claude declines a turn in a conversation stored as a message thread (beta on the Messages API, header `message-threads-2026-08-12`), the way forward is a new thread. Threads are append-only, so the turn that prompted the decline can't be edited in place. Drop or reword it in your own copy of the conversation and send the result as a create request. Code that uses the SDK's thread helper gets this behavior automatically, while a hand-written loop needs to check for `stop_reason: "refusal"`.